`output_config.format` is the Messages API request field that carries a raw JSON schema for structured outputs, the Claude Platform feature that makes Claude's response follow a schema. It holds two keys: `type`, set to `"json_schema"`, and `schema`, which contains the schema itself.

```json
"output_config": {
  "format": {
    "type": "json_schema",
    "schema": {
      "type": "object",
      "properties": {
        "name": {"type": "string"},
        "demo_requested": {"type": "boolean"}
      },
      "required": ["name", "demo_requested"],
      "additionalProperties": false
    }
  }
}
```